The head of a website team is asked by leadership for evidence that AI tooling can raise output in web work, not just in writing. One data point comes from Anthropic itself. In the January 26, 2026 article describing how its marketers build with Claude, Anthropic reported that its Digital Marketing team built web development workflows. The company credited those workflows with increasing the team's productivity by 5x year-over-year. Anthropic listed the result next to examples from its Influencer, Customer, Product and Partner Marketing teams, so anyone citing the 5x figure should attribute it to Anthropic's account of its own Digital Marketing team.